Messages API threshold compaction (beta) on Claude Platform begins summarizing older context when a request's input tokens reach its trigger. Leaving `trigger` out gives the default of 150,000 tokens, and any value you choose has to be 50,000 or more. This Python fragment lowers it to 100,000:

```python
context_management = {
    "edits": [
        {
            "type": "compact_20260112",
            "trigger": {"type": "input_tokens", "value": 100000},
        }
    ]
}
```